# Questions and Answers: Skills According to the Claude Automation Recommender

The claude-automation-recommender skill belongs to the claude-code-setup plugin in anthropics/claude-plugins-official. It describes Claude Code skills as packaged expertise, workflows and repeatable tasks.

**When does it suggest a skill?**
Its decision framework lists six situations: generating documents (docx, xlsx, pptx, pdf, which are also in plugins); prompts or workflows that are repeated frequently; project-specific tasks that take arguments; tasks that apply templates or scripts, because a skill can bundle supporting files; quick actions invoked with `/skill-name`; and workflows that should run in isolation, which use `context: fork`.

**Who can invoke a skill?**
That depends on the frontmatter, the YAML block at the top of the skill file. Setting `disable-model-invocation: true` makes the skill user-only, which the recommender advises for side effects such as deploy, commit or send. Setting `user-invocable: false` makes it Claude-only, for background knowledge. The default, with both omitted, lets the user and Claude invoke it.

**What does a user-only skill's frontmatter look like?**
The recommender's report template shows this shape:

```yaml
---
name: [skill-name]
description: [what it does]
disable-model-invocation: true  # for user-only
---
```

**Where is the file created?**
The template places a skill at `.claude/skills/[name]/SKILL.md`.

**How does that differ from other automations?**
Hooks (automatic actions on tool events) are set in `.claude/settings.json`, and each subagent (a specialized reviewer or analyzer) goes in `.claude/agents/[name].md`. For the context7 MCP server, which provides live documentation lookup, the template gives an install command instead of a path: `claude mcp add context7`.